Every environment needs its keys reviewed after you restore a self-hosted Claude Managed Agents database, because keys revoked since the backup work again and keys created since then are gone. Start with `ant beta:environments list` to collect the environment IDs. Then, in the old archive's top directory, pass each ID as `-env` to `cma-server-admin list-keys`:

```bash
echo "$ANTHROPIC_API_KEY" | ./cma-server-admin list-keys \
  -base-url http://127.0.0.1:8400 -env env_01595EKxaaTTGwwY3kyXdtbs \
  -key-file - -all
```